Imagine a prompt prefix whose ordinary input cost on the Claude API is $1.00 USD. Storing it for 5 minutes, the default, costs $1.25, and storing it for an hour costs $2.00. The same amounts come due again whenever a request misses the cache, since a miss bills the whole prefix at the write price rather than the read price. These 1.25x and 2x ratios are the cache-write multipliers of Claude prompt caching, and they are identical across every current model.